**`APP_ID` and `APP_PRIVATE_KEY`**

`APP_ID` and `APP_PRIVATE_KEY` are the two repository secrets that hold a custom GitHub App's credentials for the Claude Code Action (anthropics/claude-code-action). `APP_ID` stores the GitHub App's ID, which is shown in the app settings. `APP_PRIVATE_KEY` stores the contents of the `.pem` private key file downloaded for the app. Both are added in the repository under Settings → Secrets and variables → Actions.